A contract for the Ninout MCP option, together with an account for Ask One, CREATIVE SURVEY, or Fan Fan Fan, is what a user must have before working on Ninout forms through Claude. Any one of the three services satisfies the account condition, but the contract is needed as well. These requirements apply to the Ninout connector, the official Ninout plugin in the Claude marketplace.